`agent_id` is one of the sources that a self-hosted Claude Managed Agents server accepts in a `{ from: <source> }` value of `inference.headers`, the file-only map of headers added to every model call. It yields the ID of the session's agent, even when a subagent makes the call. These example entries of the map label calls for metering:

```yaml
x-agent: { from: agent_id }
x-session: { from: session_id }
```

Other ID sources include `request_id`, the ID of the model call, and `environment_id`, the ID of the session's environment.